Contribution metrics in the Claude Code analytics dashboard show pull requests (PRs) and lines of code shipped with Claude Code assistance. The feature is in public beta and is available on Claude for Teams and Claude for Enterprise plans. Usage that goes through the Claude Console API or through third-party integrations is not included. Seeing these metrics requires connecting the organization's GitHub organization, and they are unavailable with Zero Data Retention enabled or customer-managed encryption keys.